Millions of students globally is the scale that Anthropic's case study reports for one small North American company in the education industry. That company converts educational content into personalized learning experiences meant to help students master complex subjects, and it does this work with the Claude Platform. The company is StudyFetch, whose CEO and co-founder is Esan Durrani.